**Briefing: Routines in Claude Code, as presented at Code with Claude**

Anthropic's Code with Claude event lists a session on proactive agent workflows, and its subject is a Claude Code feature called routines. The session abstract is short, but it sets out what a routine is for, which decisions shape one, and how a user starts building one.

*What a routine does.* In the abstract's words, routines "turn Claude Code into a proactive teammate that reads your repo and opens a PR before you've opened your laptop." A PR is a pull request, a proposed set of code changes submitted for review. The word "proactive" points to timing: in the picture the abstract draws, the repository has been read and the pull request opened before the developer sits down to work.

*What goes into one.* The abstract says that three kinds of decisions stand behind any routine, and it names them as trigger, context, and steering. The session promises to teach attendees these decisions.

*How the session is framed.* Attendees are told that they will see one routine built end to end. The abstract closes by saying that they will leave "one /schedule command away" from their first routine, which identifies `/schedule` as the Claude Code command through which a user sets one up.

These descriptions are the abstract's own claims about the feature and about what the session covers.